"We've pulled the plug, but who do we tell, and how do we know what the intruder did?" asks the on-call engineer at a freight insurance broker. Someone may have gotten into the host that relays Claude's requests to the broker's claims server, and one token refused to revoke.

For a compromised MCP tunnel in Claude Enterprise, the report goes to the organization's Anthropic account team, and it should mention every token revoke that failed. The investigation then covers two sets of logs: the tunnel stack logs that the engineer saved earlier in the response (to `~/tunnel-logs.txt`, with another file name for each further install or project) and the logs of the MCP servers themselves. The engineer reads both for activity that nobody recognizes. Those saved files can hold sensitive data, so the copies belong on a safe system.